When an external tool or service connected to your Claude application processes data, that processing counts as a third-party integration, and Anthropic's HIPAA readiness does not cover it. A similar limit applies when Claude is accessed through a platform that a partner operates. On Amazon Bedrock and on Claude Models on Google Cloud (Google managed), the platform's compliance documentation is the place to look, because HIPAA readiness, Anthropic's arrangement for protected health information (PHI), does not extend to either one.